**Servers that need a registered client and its secret**

Managed MCP servers in Claude Desktop differ in what their identity providers demand. Some, such as Linear, Notion and Sentry, work with **Auto-register (dynamic client registration)** and need nothing registered. Others accept a public client with no secret. A third group requires the administrator to register an OAuth client and also to provide its secret, along with **Client ID** and **Authorization server** under **Bring your own client**. Two servers in this third group are Google Cloud and Box.